Priya has just inherited a C++ desktop app that embeds Zoom meetings, and each new feature request sends her hunting for a different way to wire it up. She wonders whether there is one routine she can learn once and reuse.

The singleton hierarchy guide in the Zoom plugin's Meeting SDK Windows skill, in the anthropics/knowledge-work-plugins repository, says that every Zoom Windows Meeting SDK feature follows the same 3-step pattern. The SDK is a tree of singletons, so a developer navigates to a controller and does not construct one. Next comes registering an event listener, which is the observer pattern. Only then are methods called. The guide shows it with audio:

```cpp
// Step 1: Navigate to the controller (singleton)
IMeetingAudioController* audioCtrl = meetingService->GetMeetingAudioController();

// Step 2: Register event listener (observer pattern)
audioCtrl->SetEvent(new MyAudioEventListener());

// Step 3: Call methods
audioCtrl->MuteAudio(userId, true);
```

Priya can apply those three steps to whichever feature comes next.